**Server-side fallback, defined**

Server-side fallback moves the retry of a refused request into the Claude Messages API itself. When the requested model declines, the API runs the request again on a different model, and the app receives one response. The feature is in beta. Turning it on takes two things: the `fallbacks` field on the request and the `server-side-fallback-2026-07-01` beta, which must be sent with each request.

```python
client = anthropic.Anthropic()

response = client.beta.messages.create(
    model="claude-opus-5-6",
    max_tokens=1024,
    fallbacks="default",
    messages=[{"role": "user", "content": "How do I prevent buffer overflows in C?"}],
    betas=["server-side-fallback-2026-07-01"],
)
```

This example uses the Python SDK.